# Troubleshooting: Claude Design output doesn't look like our brand

**Applies to:** Claude Design on Team and Enterprise plans.

**Symptom:** Designs work, but they look generic and don't use the organization's typography, color palette, or component patterns.

**Cause 1: no design system exists yet.** A design system is what makes Claude Design projects reflect a brand automatically. People who start before it is set up receive functional designs that don't carry the brand. The fix is to have an experienced designer build the system before access widens further. The designer gathers brand assets such as codebases, slide decks, or other design references, creates the design system from a chat or from Claude Code, and validates that Claude's generated designs are consistent with the brand.

**Cause 2: the setup is blocked by a setting.** If Design systems is off, the designer needs to ask an Owner to turn it on in Organization settings > Artifacts.

**Cause 3: the system exists but hasn't been shared or made the default.** Anyone with access to design systems is able to create one, yet that access doesn't include publishing it to the whole organization. An Owner or Primary Owner is the only person who can share it with everyone or set it as the default.

**Cause 4: the work is for another brand.** Organizations can keep multiple design systems for different brands or sub-teams. The one preselected on a new design is the default, so check whether that system is the right one for the project.

**Not required:** having each team member upload brand assets. After an Owner or Primary Owner sets the default design system, it is already selected when a new design starts.